About 15 minutes of running time, ending with peak calls and BigWig coverage tracks, is what the bio-research plugin's pipeline reference (in anthropics/knowledge-work-plugins) says to expect from a trial run of its ATAC-seq pipeline. The trial combines two profiles, `test` and `docker`, pins the release with `-r 2.1.2` and sends output to `test_atacseq`. Put together, this is the test command for nf-core/atacseq:

```bash
nextflow run nf-core/atacseq -r 2.1.2 -profile test,docker --outdir test_atacseq
```